Paying $0.49, $0.57, or 2.8 times the lowest of those figures for the same 20 issues came down to one step in the prompt. Those were Anthropic's mean costs per triage run on Claude Sonnet 5 in August 2026 for a one-line reply, a two-line reply and a six-section memo. Truncation played no part, because every response finished under its `max_tokens` limit (700 for both short replies, 3,000 for the memo). The variable was the final-answer format instruction, which tells the agent what shape its closing output must take.